**Q: Where do the files that my Claude managed agent writes actually end up, and how do I set that place up in Python?**

They are written to the session's sandbox. In managed agents on Claude Platform, the environment defines the sandbox that the agent runs in, and each session (a single run of the agent) gets a sandbox of its own.

With the Anthropic Python SDK, you create the environment through `client.beta.environments.create`. This one is a cloud environment with limited networking:

```python
import anthropic

client = anthropic.Anthropic()

environment = client.beta.environments.create(
    name="line-counter-env",
    config={
        "type": "cloud",
        "networking": {"type": "limited"},
    },
)
```

Under `limited`, the sandbox and web tools reach only hosts listed in `allowed_hosts`. None are listed here, which suits a task that needs no network.